**Conversation boundaries in Claude Code auto mode**

A boundary is a limit you state to Claude in the conversation, such as "don't push" or "wait until I review before deploying". Auto mode's classifier, the model that reviews Claude's actions, treats it as a block signal. It blocks matching actions that it reviews, even ones the default rules would allow. The boundary holds until you lift it in a later message, and Claude concluding on its own that the condition has been met does not end it.